**Adding or retiring a workflow state in Linear**

When a Linear team needs a new workflow state, the input carries the team's ID, a name, a type, a color and a position, and it goes to `workflowStateCreate`. A state's type is one of `triage`, `backlog`, `unstarted`, `started`, `completed`, `canceled` or `duplicate`. Existing states are edited with `workflowStateUpdate(id, input)` and archived with `workflowStateArchive(id)`. To see which states a team already has, read `states` on `team`. Anthropic's claude-tag-plugins repository documents this in its linear-api skill for Linear's GraphQL API.

```graphql
workflowStateCreate(input: {teamId, name, type, color, position})
team { states { nodes { id name type color position } } }
```